Either of two things should be enough, thought the developer of a pet-adoption matching service: a token from the matcher workload, or a token from the shelter team. Tokens that meet only one of the two checks keep being refused Claude API access.

```json
{
  "match": {
    "subject_prefix": "svc:matcher",
    "claims": { "team": "shelter" }
  }
}
```

This is the `match` block of a Workload Identity Federation rule, which decides whether an identity provider's JWT is exchanged for an Anthropic access token. Its matchers (`subject_prefix`, `audience`, `claims` and `condition`) combine as a logical AND. Anthropic accepts a JWT only when every populated matcher is satisfied, so this rule requires both the `sub` and the `team` value. A verified JWT that misses one gets `401 authentication_error`.

Emptying the block is no workaround, because Anthropic rejects a `match` block with no matchers.